A senior advisor dislikes software that asks "are you sure?" after he has already told it what to do. When he starts the portfolio-rebalance-review skill in Anthropic's Claude for Financial Advisors plugin, the skill's instructions treat that invocation as the go-ahead to run the review. Once Claude has the household, the skill tells it to say up front that the review can take a few minutes once portfolio data starts flowing across steps, rather than asking whether to proceed. He gets a notice about the wait instead of a request for permission. This covers running the review only: across the plugin, any action that writes back to an external system still needs the advisor's explicit approval.